**How to review a change in Claude Code 2.1.223**

1. **Separate the work if needed.** Since 2.1.221, a session forked with `/fork` creates a new worktree of its own, meaning a separate git working directory, and no longer works in the original session's checkout. A background session commits and pushes to preserve its work, follows the git instructions in your CLAUDE.md, opens a draft PR only when the task calls for one, and always finishes by saying where the work lives.

2. **Quiet the display in VS Code.** Focus view, added in 2.1.221, hides tool activity behind an expandable summary for each turn and shows a live indicator of the running tool. Toggle it from the chat menu, with `Ctrl+Alt+F`, or with the "Claude Code: Toggle Focus view" command.

3. **Read the diff.** Open `/diff`. From 2.1.222 it uses raw git blob content and ignores any diff drivers and textconv configured in the workspace. The Remote Control workspace diff and the file-edit diffs in Claude Code on the web sessions were changed the same way.

4. **Request the review.** The `/code-review` command reviews the current diff or a PR, and in 2.1.223 `/review` became an alias of it.

```
/code-review <level> <pr#>
/code-review high
/code-review ultra
```

The first line is the form for a PR. The second sets the effort level to high. The third runs a deep cloud review.

5. **Repeat without retyping.** Running `/code-review` with no effort level reuses the level you typed last, so type a new level whenever you want to change it.